A narrow Bash or PowerShell allow rule, such as `Bash(npm test)`, carries a risk in Claude Code's auto mode. By default, Claude Code resolves these rules before the classifier that reviews tool calls gets to run, unless the command carries per-command allowed domains. A destructive argument can therefore pass without the classifier seeing it, for example a script path or a flag that the rule's prefix didn't anticipate. Setting `autoMode.classifyAllShell` to `true` suspends such rules.